The review of a marketing vendor's contract is finished, and Yuki, the in-house lawyer, now has chores: explain the result to the head of marketing, send edits back, and make sure that nobody forgets the renewal.

The last step of the `/commercial-legal:review` skill, in Anthropic's Commercial Counsel plugin, is to offer four follow-ups. The first is a stakeholder summary for the business owner. The second is a redline .docx with tracked changes. The third is creating a CLM record, which depends on a CLM being connected. The fourth is adding the agreement to the renewal register, which applies if auto-renewal was found. These are offers for Yuki to take up or decline. Her contract renews automatically, so the register option is relevant, while the record option is not because her team has no CLM connected.